**Loop passes in a Claude agent are set by the task breakdown**

A pass of a Claude agentic loop is one cycle of running requested tools, returning their results, and calling the Claude API again. The number of passes follows from how the model splits up the work. Asked to schedule a weekly standup for four Mondays, `claude-opus-5-6` might need one pass or several. The developer's code does not have to know the figure ahead of time, because it continues only while `stop_reason` equals `"tool_use"`.